**Adding a field to the browser's tool entry**

Amara maintains a travel-booking assistant that passes a browser object straight into `tools=[browser]`. She wants a `cache_control` field on that tool definition and has started writing code to rebuild the entry as a dictionary by hand.

No workaround is needed. The browser toolset (`browser_toolset_20260801`) of the Anthropic Python SDK is a single `tools[]` entry that declares a family of member tools, and its `tool_configs` option sets other fields of that entry.

```py
# MyBrowser subclasses BetaAbstractBrowserToolset20260801
browser = MyBrowser(
    backend,
    tool_configs={"cache_control": {"type": "ephemeral"}},
)
```

When `tool_configs` is left unset, none of these extra fields are sent. It is a different option from `configs`, which turns individual members such as `read_console` on or off. If Amara changes `tool_configs` later, she builds a new toolset and a new runner.